**Orange is Anthropic's lead accent color, with blue and green behind it, right?**

That matches the ranking in the brand-guidelines skill, which Anthropic publishes in its anthropics/skills GitHub repository to apply its official colors and typography. The skill names three accent colors in order. Orange, `#d97757`, is the primary accent. Blue, `#6a9bcc`, comes second as the secondary accent, and Green, `#788c5d`, is the tertiary one. These three are listed separately from the skill's four main colors (Dark, Light, Mid Gray and Light Gray), which handle text, backgrounds and secondary elements.